A logistics company runs a shipment-tracking MCP server inside its network, reached from Claude Enterprise through an MCP tunnel. Its identity provider is private too, so sign-in fails, and the engineer isn't allowed to edit the provider's metadata. She needs somewhere else to tell Claude which URLs to use.

The **Tunnel OAuth configuration**, a connector setting, holds those URLs while the metadata documents stay untouched. Once the authorization server has a tunnel route, she gathers five values for an Owner: **Issuer**, **Authorization endpoint**, **Token endpoint**, **Registration endpoint (optional)** and **Requested scopes**.

For each endpoint she copies the path, such as `/oauth/token`, exactly as the authorization server's metadata gives it. That metadata is usually at `/.well-known/oauth-authorization-server` or `/.well-known/openid-configuration`. The hostname may become a tunnel hostname for some fields, but the path is never rewritten.